**I found a second "Who can tag Claude" row on the Slack page in the Claude Tag admin settings. Do I have to set both?**

No, there is only one setting, and it decides who may use Claude Tag, Claude's presence in your Slack workspace. The `Who can tag Claude` row on the Slack page's `Advanced` tab, in the `Access` group, has an `Edit` that takes you to the same setting on the main Claude Tag page (Organization settings › Products › Claude Tag in claude.ai). The `Access` group can hold one extra option: when your organization sits under a parent enterprise organization, it also offers `Restrict to your verified domains`.